`--safe-mode` starts Claude Code with every mod you installed turned off for that one session. A mod is a plugin whose event handlers run inside Claude Code. The flag reaches further than mods: it also disables your other customizations. When only one mod needs to stop, use the **Installed** tab in `/plugin` instead, and disable or uninstall that mod's plugin. Undoing the same change turns mods back on.